**Where an MCP server finds each value for the last step**

To close Azure DevOps Bug #4522 as a duplicate of Bug #4301, an MCP server needs the resolution from an earlier round and the work item ID that the user just supplied. Both arrive in the last retried request. The resolution comes out of the echoed `requestState` once the server decodes it, and the ID 4301 sits in `inputResponses`. No required field is missing at that point, so the server performs the update and returns `"resultType": "complete"`. This ends the `update_work_item` example in Model Context Protocol SEP-2322, created 2026-02-03 and kept as a historical record.